**Q: I've written plenty of one-off integrations in my time. As I understand it, the point of the Model Context Protocol is that I target one protocol and stop writing a custom integration per data source. Have I got that right?**

Yes, that is how Anthropic describes it in "Skills explained" (March 5, 2026). The Model Context Protocol (MCP) is an open standard that gives you a standardized way to connect Claude to tools and data sources, so you build against a single protocol instead of building custom integrations for each one. The design has two roles. MCP servers expose data and capabilities. MCP clients, such as Claude, connect to those servers.